**Claude is working through my email for a Slack request and I changed my mind. How do I cancel?**

Open the task's thread and find the message where Claude says it's going to use your connectors. Beneath it is a **Stop** button; select that to stop the task. This is how Claude Tag lets you halt work that uses your personal connectors, the tools such as email or calendar on your own claude.ai account. The button is visible to you alone, so teammates reading the same thread won't see it.